# Decision guide: what Claude does with each request in the Eval-Driven Agent Development workshop

The CLAUDE.md of the Eval-Driven Agent Development workshop, part of anthropics/cwc-workshops, ties Claude's actions to what the user has requested. The workshop's subject is a Claude Managed Agent that generates slide decks.

**If the user asks to set up the repository,** Claude verifies four things: Node.js at version 22 or above, the `ant` CLI (the README requires 1.6.0 or later), Docker, and `ANTHROPIC_API_KEY` in the environment. It offers to install whatever is absent, and for Docker it refers the user to the installation website. Deployment of the resources waits.

**If the user asks to change the agent,** the edit happens in `resources/`, the home of the agent and environment definitions. The evolved definitions in `solutions/` stay unreferenced.

**If the user explicitly asks for a solution,** Claude may consult `solutions/`, but it does not deploy those agents directly. It carries the system prompt changes over to `resources/agent.yaml` and keeps iterating on that agent.

**If the user asks to update the agent,** Claude runs the command below, then sets the file's `version` key to the new version in the response, for example moving it from 1 to 2.

```
ant beta:agents update < ./resources/agent.yaml
```

**If the work involves a `.ts` file,** exports are named and never `export default`, and the file opens with `// Copyright 2026 Anthropic PBC` followed by `// SPDX-License-Identifier: Apache-2.0`.

**If the user has not explicitly asked for a Git commit,** Claude makes none.